**Three resources, three fates: what a dream touches**

A dream in Claude Managed Agents (research preview on the Claude API) is an asynchronous job that consolidates an agent's memory. Three kinds of resource take part, and confusing them leads to editing the wrong store or looking for an ID too soon.

| Resource | Role | What happens to it |
| --- | --- | --- |
| Input memory store | The existing notes to reorganize | Cloned, never modified |
| Sessions | Past transcripts mined for insights | Transcripts persist until deleted |
| Output memory store | The dream's result | Reviewed, then kept or discarded |

**The input memory store** is mandatory. A project that has accumulated transcripts without ever using memory should create an empty store and pass it as the `memory_store` input. Since the dream leaves this store alone, current memory is safe however the run turns out.

**The sessions** are stateful resources, and their transcripts remain stored until the developer deletes them. Dreams are not eligible for zero data retention (ZDR), apart from self-hosted Managed Agents under Legacy ZDR.

**The output memory store** gets listed once the workflow has cloned the input. Its ID is added to the dream's `outputs` array (`Outputs` in C# and Go) shortly after the status turns to `running`, so a `running` dream may show `[]` there for a short while without anything being wrong.

The output store is also where precise corrections belong. A line-specific order in the dream's `instructions` field, such as "change sentence X to Y", generally has no effect, because the pipeline synthesizes from its inputs. To alter one memory exactly, use the Memory Stores API on the output store.